**Code review: an event handler for Claude Managed Agents (Python)**

The pull request adds this function, which receives one Claude Managed Agents session event as a parsed JSON dictionary and returns an action label:

```python
def classify(event):
    t = event["type"]
    if t == "agent.thinking":
        return "show_reasoning_text"
    if t == "agent.custom_tool_use":
        return "run_tool_now"
    if t == "session.status_terminated":
        return "page_on_call"
    if t == "session.updated":
        return "overwrite_cached_session"
    return "ignore"
```

**Thinking branch.** There is no reasoning text to show. `agent.thinking` reports progress only and leaves the thinking content out. Turn this branch into a spinner. The function also drops `agent.message`, which is where the agent's text output arrives, so that type needs a branch.

**Custom tool branch.** Running every call unconditionally skips a required check. When the agent invokes a custom tool, `evaluated_permission` on the `agent.custom_tool_use` event says whether the client should run the call and send `user.custom_tool_result`.

**Terminated branch.** This would page someone for successful sessions too. `session.status_terminated` means the session is over and can never be used again, and completion triggers it just as an error does. For alerting, look at `session.error`, which reports errors during processing. Note that `session.status_rescheduled` follows a retryable error and means the session is ready for the orchestration system to pick up, while `session.status_running` shows the agent at work.

**Updated branch.** Overwriting the cache loses data, because `session.updated` contains only the fields that changed. Merge them in, and treat `budget: null` as a real value meaning the budget was removed. Spending figures come from another event: `session.usage` is a snapshot of cumulative usage and tracked list cost.